**`--debug`, `--base-url`, `--format-error`, and `--transform-error`**

Four global flags of the `ant` CLI, the command-line tool for the Claude API, control diagnostics, the request destination, and error output:

- `--debug` prints the full HTTP request and response to stderr.
- `--base-url` overrides the API base URL.
- `--format-error` behaves like `--format`, which picks the output format, but applies to error responses.
- `--transform-error` behaves like `--transform`, which filters or reshapes a response with a GJSON path expression, but applies to error responses.